A credit analyst at a bank opens a borrower's model and finds that the optimistic case looks more indebted than the expected case. The 3-statement-model skill in Anthropic's anthropics/financial-services repository has a check for this ordering. When credit analysis is requested or the template requires it, Claude validates that the Upside case shows the strongest credit profile.

Leverage should run Upside < Base < Downside, because lower is better. Coverage and liquidity should each run Upside > Base > Downside, because higher is better. The analyst's model fails the leverage test.

Her borrower's loan also has covenants, which set thresholds for such metrics. If debt covenants are known, the skill tells Claude to add explicit compliance checks that compare the actual metrics to the covenant thresholds.